The agent toolset in Claude Managed Agents has eight built-in tools, and typed SDKs model their overrides with eight separate types instead of a single shared one. Any entry in the toolset's `configs` array is one member of that union, discriminated by `type`. An override for `bash` is a `BetaManagedAgentsBashToolConfigParams`, one for `web_search` is a `BetaManagedAgentsWebSearchToolConfigParams`, and one for `web_fetch` is a `BetaManagedAgentsWebFetchToolConfigParams`.